**Reading the sender and content of a peer message**

Displaying a peer message calls for two things: who sent it and what it says. Release 0.3.205 of the Claude Agent SDK for TypeScript exposed both in structured form on peer-message session events. The decoded message body is available as `body`, while the sender's display name is available as `name`.